The `description` field of a sub-agent's `AgentDefinition`, as used in Anthropic's Agent SDK workshop (Python), tells the main agent when to delegate to that sub-agent. Its reader is the main agent, also called the orchestrator, so it should be written from the orchestrator's perspective. The workshop's translator sub-agent uses this text:

```python
description=(
    "Translates text between languages. Use when you need to "
    "present content in a different language than the source."
),
```

The "you" in that text is the main agent.